`agentPushNotifEnabled` is a Claude Code setting that allows Claude to send a push notification to your phone whenever Claude decides one is worth sending. A long task finishing is a typical occasion. In a local session, Claude can send such a notification while Remote Control is connected. The key does not deliver anything by itself: you also have to complete the setup steps for mobile push notifications before any alert reaches your phone.

```json
{
  "agentPushNotifEnabled": true
}
```